A freelance data engineer runs Claude Code with an Anthropic API key and no claude.ai subscription. Before a long migration job, she wants to know what this way of signing in costs her in features.

Her setup is the Anthropic Console provider, which covers both an API key and signing in to a Console account without one. All Claude Code features that require a Claude subscription are unavailable to her. In exchange, every CLI capability that varies by provider is available on the Console, with one condition: fast mode with Claude Opus 5 requires provisioned access. If she plans to use fast mode on Opus 5, she needs that access first.

Desktop has only partial support with Console authentication. It works through Claude Desktop on 3P with the Claude API.